**Any use for someone who doesn't write code?**

*Hi all! I'm a technical writer, and I keep my docs drafts and meeting notes in a folder that I open in VS Code. With "Code" in the name twice, I figured Claude Code in VS Code wasn't meant for me. Am I wrong?*

You can use it. The Claude Code extension for VS Code works for documentation and notes as well as for code. Claude can read, create, and edit the files in your project in all three cases. Open one of your drafts, bring up the chat panel that the extension adds beside your files, and ask Claude to fix the typos or start a new notes file.